**Seeing a hostname the way Anthropic's servers see it**

Before handing a new MCP server to his museum's staff, Luis wants proof that claude.ai will be able to connect to it. He has opened the URL on his office laptop, but that only shows how the name looks from inside the building.

A claude.ai connector reaches the server from Anthropic's infrastructure over the public internet, so the useful test is a DNS lookup from outside. Luis runs this on a machine that is not on his network, with his own hostname in place of the example:

```bash
dig +short your-server.example.com
```

A public DNS lookup service works as an alternative. Every address in the output must be globally routable. A single private, carrier-grade NAT, loopback or link-local address makes Claude reject the connection and report "Couldn't reach the MCP server," even when public addresses are listed beside it.